A wholesale furniture distributor wants Claude to look up accounts in its CRM. The CRM hands out access tokens only in exchange for a signed assertion, so an engineer has been running a script that mints a token and pastes it into a header setting by hand.

The Claude Tag API, a beta for Claude Enterprise organizations only, can take over that job. Add a credential of type `oauth2_jwt_bearer` to the Claude Tag Bundle. Claude Tag then signs a JSON Web Token (JWT) using RS256, trades it for an access token through the flow defined in RFC 7523, and places the token in the `Authorization` header of Claude's matching request. Any `Authorization` header that Claude itself sent is removed first. The engineer stores an RSA private key in the credential instead of a pasted access token.